Choosing a cloud is the open question for a startup that builds pricing tools for independent bookstores. Its nodes may end up unable to run gVisor or Kata, so the founders want to know which clusters allow agent sandboxes as plain containers.

Self-hosted Claude Managed Agents can run sandboxes under `runc`, the standard container runtime, only on a cluster outside Google Kubernetes Engine (GKE). The sandbox values file, `cma-values.yaml`, must have `platform` set to `eks`, `aks`, or `generic`.

Using `runc` waives one requirement, the sandboxed runtime. The cluster must still meet the rest of the requirements for other clusters, and it needs nodes that carry sandboxes alone. Anthropic recommends gVisor or Kata where they run, since `runc` leaves agents' commands sharing the node's kernel, and a kernel flaw can give an agent control of the node and its pods.